**Check files** is an Inference hooks switch, in beta for Claude Enterprise organizations and off by default. When on, it sends the AI security server a file frame, a verdict request about a file, for each file that a file check covers, and waits for the answer. Some uploads aren't covered. Turning the switch off also turns off **Send file content** and ends the file size limit. After **Check files** is turned on again, **Send file content** remains off until it is re-enabled separately.